**Q: Need the model list. What can my agent run on if it uses custom tools in a Claude Managed Agents self-hosted sandbox? Is Haiku in?**

Yes, two Haiku models are included. This beta feature supports 20 models, grouped here by family:

- Fable: `claude-fable-5-2`, `claude-fable-5-1`, `claude-fable-5`
- Mythos: `claude-mythos-5-2`, `claude-mythos-5-1`, `claude-mythos-5`, `claude-mythos-preview`
- Opus: `claude-opus-5-6`, `claude-opus-5-5`, `claude-opus-5`, `claude-opus-4-8`, `claude-opus-4-7`, `claude-opus-4-6`, `claude-opus-4-5-20251101`
- Sonnet: `claude-sonnet-5-6`, `claude-sonnet-5-5`, `claude-sonnet-5`, `claude-sonnet-4-6`
- Haiku: `claude-haiku-5-5`, `claude-haiku-4-5-20251001`

Copy the IDs exactly. Two of them carry a date suffix, `claude-opus-4-5-20251101` and `claude-haiku-4-5-20251001`, and the others do not. The feature is in beta on the Claude API and on Claude Platform on AWS, with the header `managed-agents-2026-04-01`.